An `agent_toolset_20260401` entry passed to `sessions.update()` in Claude Managed Agents (beta) takes its permission policy under `default_config` and per-tool switches under `configs`, where each tool is identified by `name`. In Python:

```python
client.beta.sessions.update(
    session.id,
    agent={
        "tools": [
            {
                "type": "agent_toolset_20260401",
                "default_config": {"permission_policy": {"type": "auto"}},
                "configs": [
                    {"name": "web_fetch", "enabled": False},
                    {"name": "web_search", "enabled": False},
                ],
            },
        ],
    },
)
```

The session must be `idle`. Since `tools` is replaced in full, any other tools that the session should keep belong in the same array.